**Briefing: Claude Mythos 5.2 in AWS GovCloud (US)**

*What was announced.* On November 30, 2026, Anthropic published a changelog entry titled "Claude Mythos 5.2 is now available in AWS GovCloud (US)." The entry said that U.S. public sector security teams could now apply to work with the model for cyber defense, and it named Amazon Bedrock as the service through which they would reach it in that environment.

*How Anthropic positioned the model.* In the announcement, Anthropic called Claude Mythos 5.2 "our most advanced cybersecurity model." The description is Anthropic's own and dates from that November 30, 2026 entry.

*What it is for and who can use it.* The stated use of Claude Mythos 5.2 in AWS GovCloud (US) is to find and fix vulnerabilities. Access comes with conditions on the team: it is a U.S. public sector security team, it is eligible, and it has been verified.

*What was already there.* Two other Claude models had reached AWS GovCloud (US) earlier. At the time of the announcement, Claude Opus 5.5 and Claude Sonnet 5.5 were already generally available in that environment. Claude Mythos 5.2 arrived on different terms, since working with it required an application and verification. The word "available" in the entry's title therefore meant available to teams that applied and were verified.